Cohort classes delivered through an iOS app built on the Zoom Video SDK are described in the Zoom plugin for Claude as needing session templates, controls for the facilitator, and layout handling across multiple scenes whose lifecycle cleanup is predictable. This is the fifth iOS high-level scenario in that partner-built plugin from Anthropic's knowledge-work-plugins GitHub repository, and it goes by the name "training cohorts."